**Q: Set Claude Code's policy helper refresh to 30000 ms for 30-second updates. Valid?**

No, that is below the floor. `policyHelper.refreshIntervalMs` is the managed setting that controls how often Claude Code re-runs the policy helper, the executable that computes managed settings. It takes an integer in milliseconds, and the allowed values are `0`, which disables refresh, or any number of at least `60000`. One minute is therefore the shortest interval you can configure.

If you leave the key out, it is unset, which is the default. Claude Code then runs the helper once at startup. For the fastest permitted refresh, use this in `managed-settings.json`:

```json
{
  "policyHelper": {
    "path": "/usr/local/bin/claude-policy",
    "refreshIntervalMs": 60000
  }
}
```